Ending Anthropic's access to an Enterprise Frontier Safeguards (EFS) Amazon S3 bucket for Claude means removing seven roles and their policies and nothing more. After reading "Stop using your bucket" in the documentation, run `terraform destroy` with `"-target=aws_iam_role.anthropic" "-target=aws_iam_role.transcripts_and_review"`, in the region and with the values you applied. Expiry continues for transcripts and review files, while retained data waits for you to delete it. A full destroy is blocked by `prevent_destroy` on the key, bucket, settings and bucket policy. That protection ends when a block is deleted from the file, so run `terraform state rm` beforehand on anything you want kept.